**Turning a first response into a pinned toolset (Python)**

Locking in a remote Model Context Protocol server's tools with the Python SDK starts from a response to an unpinned request. Below, `first` is the result of `client.beta.messages.create` with the MCP connector beta `mcp-client-2026-09-15` (`mcp-client-2026-11-21` works too).

```python
listing = next(block for block in first.content if block.type == "mcp_tool_listing")
pinned = {
    "type": "mcp_toolset",
    "mcp_server_name": "example-mcp",
    "tools": [
        {
            "name": tool.name,
            "description": tool.description,
            "input_schema": tool.input_schema,
        }
        for tool in listing.tools
    ],
}
```

The second request sends `tools=[pinned]`. For type hints, server entries (`"type": "url"`, `url`, `name`, `authorization_token`) use `BetaRequestMCPServerURLDefinitionParam` and messages use `BetaMessageParam`, both from `anthropic.types.beta`.